**I track my Claude eval budget with a running total that I bump after each successful round. Good enough?**

That approach has two problems. In the `/claude-api hillclimb` loop, cumulative spend is never a maintained counter. It is calculated from the recorded files, and it has two parts:

- `sum(cost_usd)` over every round's `vN/results.jsonl`, the per-case results file
- the billed `usage` recorded on failed attempts in each variant's `errors.jsonl` sidecar file

Your total breaks the no-counter rule, and it also misses the second part. Failed attempts that were billed cost real money, so failed spend is still spend and counts against the budget. Drop the counter and recompute the sum from those files when you check the budget.